**Comparing dataset origin, reference labels and predicted labels on one embedding**

Three columns color the joint UMAP of reference and query cells: `dataset` (whether a cell is reference or query), `cell_type` (the reference annotation) and `predicted_cell_type` (the label scANVI predicted for query cells). The embedding is built with scanpy, imported as `sc`, on the `X_scANVI` latent representation of the merged object, with two plot columns:

```python
sc.pp.neighbors(adata_combined, use_rep="X_scANVI")
sc.tl.umap(adata_combined)
sc.pl.umap(adata_combined, color=["dataset", "cell_type", "predicted_cell_type"], ncols=2)
```

That recipe appears in the label transfer reference of the scvi-tools skill, included with the bio-research plugin in Anthropic's knowledge-work-plugins repository.